**Will counting tokens cause a summary?**

No. A conversation may already be beyond its compaction trigger, and measuring it still produces no new summary, even with the `compact_20260112` edit attached. Summaries that threshold compaction (beta, Claude Messages API) wrote earlier and that sit in the prompt as `compaction` blocks are taken into account. A dashboard showing how much context an agent really uses after earlier compactions can get that number from the token counting endpoint, `/v1/messages/count_tokens`.